Genspark spelled out its bet on a billboard along US-101 in San Francisco: a three-day work week. The premise, as told in Anthropic's Genspark customer story, is that AI can handle busywork such as aligning slide bullets, building pivot tables and formatting documents. "We want to bring the Claude Code experience that software engineers have to all white-collar workers," CTO Kay Zhu said. He called the distribution of the latest AI capability "super uneven," since a lot of people have not experienced it yet.